**The workspace exists, so leave the request alone**

Resending is the wrong response to one particular result of creating a workspace with a customer-owned Google Cloud Storage bucket through the Claude Admin API. That request is Create Workspace with the same `inference_data_privacy` settings used for an attach, and it yields a workspace on Enterprise Frontier Safeguards (EFS, in beta) whether or not the organization has Legacy Zero Data Retention (ZDR). The result in question tells you the workspace has already been made, and its code is `workspace_created_incomplete`.